After a two-hour board meeting, the secretary of a housing cooperative has scattered notes and needs a tidy summary that members can find alongside the cooperative's other shared pages. She would rather not draft it in one place and move it by hand.

The cooperative uses ActVox, so the `actvox-document` skill in the ActVox plugin for Claude applies. It is for when a user wants a document saved as an ActVox page, and a meeting summary is one of the kinds it names. The others are a brief, memo, report, plan, PRD (product requirements document) and research document. The skill researches, structures the content and writes the page through the actvox MCP server, the plugin's channel into the workspace. The secretary asks Claude for a meeting summary saved as an ActVox page, and the result goes into the shared workspace.